The `journal-entry-prep` skill, part of the finance plugin in Anthropic's anthropics/knowledge-work-plugins repository, opens with a notice marked "Important" that limits its role. The notice reads: "This skill assists with journal entry workflows but does not provide financial advice. All entries should be reviewed by qualified financial professionals before posting." The review it calls for covers every entry and comes before the entry is posted.